Where should a menu-translation guide and its spell-check script go so that an agent finds them? A developer on a restaurant ordering kiosk asks this before her first commit. Claude Managed Agents (beta) discovers skills, which are instruction folders built around a `SKILL.md` file, at exactly `.claude/skills/<skill-name>/SKILL.md`. The `.claude` directory sits at the repository root, and each skill is one directory level deep. Supporting files go inside the skill's own directory:

```
your-repo/
  .claude/
    skills/
      menu-translation/
        SKILL.md
        scripts/
          check_spelling.sh
      allergen-labels/
        SKILL.md
  src/
```

A session in a cloud sandbox that mounts this repository through a `github_repository` resource scans the directory at session start and finds both skills. A `SKILL.md` placed directly in `.claude/skills`, or nested one level deeper, isn't discovered at session start. The skills load without review, so the repository has to be a trusted one.